The `any` value of the Claude API's `tool_choice` parameter, written `tool_choice={"type": "any"}` in the Anthropic Python SDK, fits applications that should always call a tool and never produce a non-tool response. An SMS chatbot is the typical case: its only way to reach the user is a `send_text_to_user` tool, so its replies have to be tool calls. With `any`, Claude must use one of the provided tools but chooses which. The setting works on Claude Haiku 5.5; Claude Opus 5.5, Claude Sonnet 5.5, and Claude Fable 5.1 answer it with a 400.